The Coursera connector is an integration listed in the Claude marketplace on claude.com, where it carries the tagline "Transform your prompts into active skill-building." It links Claude with an organization's learning content, so that the organization's trusted Coursera catalog becomes available in the flow of Claude conversations. The listing describes this link between Claude and the learning content as seamless and includes an "Add to Claude" button.